**I've been writing async JavaScript for years, and I'm assuming I can just `await` the calls in the embeddable version of Zoom's web Meeting SDK. Is that right?**

Yes. The embeddable version is called Component View, and the `zoom-meeting-sdk-web` skill in the partner-built Zoom plugin (in the `anthropics/knowledge-work-plugins` repository) gives its API style as Promises. The skill's own minimal example awaits the join call on a client made with `ZoomMtgEmbedded.createClient()`:

```ts
await client.join({
  signature,
  sdkKey,
  meetingNumber,
  userName,
  password,
});
```

The same assumption does not carry over to Client View, the full-page option of the Zoom Meeting SDK for Web built on the `ZoomMtg` object. According to the skill, Client View has a callback-based API rather than a Promise-based one.